The developer of a recipe-planning app sees traffic climb every Sunday evening. He wants to know how close his Claude API calls come to their ceiling during those hours, and whether the prompt caching he added last month is being used. So far he has been tallying requests in his own logs and guessing.

The Console Usage page has rate limit charts that answer both questions. Launched on September 5, 2025, these charts let a developer monitor API rate limit usage and caching rates over time. He opens the Usage page in the Console, looks at rate limit usage across several Sundays to see how the peaks behave, and checks the caching rate over the same period to see whether it changed after his update.